**A plugin stops being installable after a relevance edit**

If users can't install a plugin from a Claude Code marketplace right after someone edited its suggestion settings, check whether a value grew too large. An eleventh `cli` entry, for instance, passes that signal's cap of 10. When a recognized field in the `relevance` object of `marketplace.json` goes over its limit, Claude Code treats the plugin's entire entry as invalid, and installation from that marketplace stays blocked until the operator corrects it. The command that reports these limits is `claude plugin validate`.